How to build, test, and lint the project, which conventions really matter, and which mistakes Claude keeps repeating: this is roughly what a new team member needs on a first day. The same short list is the editing standard in Claude Code after running `/init`, the command that drafts a context file from the repo. An engineer keeps those items and cuts the rest from the generated CLAUDE.md.